**Claude in Jamf's platform evaluation**

Claude stood out in Jamf's evaluation of enterprise AI platforms for the quality and nuance of its responses, according to Anthropic's case study. The tasks Jamf cared about most were complex analytical work, long-form drafting and situations requiring careful reasoning. The context window also proved significant for Jamf's use cases involving large documents and technical content.